**Too much data, and the key metric missing**

Hannah asked Claude to "get the financials" on a software company. She received far more figures than she could use, yet the free cash flow numbers she cared about were not there.

When Claude is connected to multiple financial tools and sources, it has access to vast amounts of data. A prompt without specific references may return more data than needed or miss critical metrics. Clear, specific instructions save time and improve accuracy. Hannah can name the platform, the metrics and the period:

```
Using Daloopa, get the company's revenue, operating margins, and free
cash flow for the last 12 quarters, plus segment revenue breakdowns.
```

Working with financial data connectors this way uses capabilities available to Claude Enterprise customers, and the connectors may require subscriptions or licenses with the providers.